`skipDangerousModePermissionPrompt`, when `true`, removes the confirmation dialog that Claude Code shows before a session enters `bypassPermissions` mode, the mode that runs everything without asking. It covers both routes into that mode: the `--dangerously-skip-permissions` flag and `defaultMode: "bypassPermissions"`.

```json
{
  "skipDangerousModePermissionPrompt": true
}
```

You may find the key already present, since accepting the dialog once makes Claude Code write `true` to it in your user settings.